Placing an order, sending a message and agreeing to terms have no dedicated action names in Claude's browser toolset (beta, Python and TypeScript SDKs). Each is carried out with everyday actions, so an approval callable that asks only about `javascript_exec` and `file_upload` lets them through unasked. If a human must approve these steps, make your `confirm` callable raise the question for the ordinary members that perform them, such as `left_click` and `type`.